**Reading Slack content and sending a message from Claude**

Reading a channel, a thread or a user profile in Slack each has its own tool for Claude: `slack_read_channel`, `slack_read_thread` and `slack_read_user_profile`, respectively. Sending a message is handled by a separate tool named `slack_send_message`. All four sit beside a set of search tools and a set of canvas tools in the Slack connector for Claude, listed in the Claude marketplace on claude.com.